Google Play subscribers may wait for their larger Claude API credit after switching to a higher Claude plan, though no longer than their next renewal, which is the latest the $200 USD amount arrives. The standard pattern is faster: a prorated amount of API credits immediately, followed by $200 USD in every billing cycle. Both timelines describe an upgrade from Claude Max to Claude Ultra.